# MCP tunnel credentials in the Compliance API activity feed

The Compliance API endpoint `GET /v1/compliance/activities` lists what happened in an organization as a series of activities, each with a `type`. Two of those types describe an MCP tunnel credential going out of use. Their names look alike, but they concern different credentials and carry different fields.

**Revocation.** A `tunnel_token_revoked` activity appears when an access token for MCP tunnels was revoked. The token is always identified by `token_id`. A `token_name` may also be present. It holds the name that the administrator gave the token at creation, so it can be null or absent, for example when the token was never named.

**Rotation.** A `tunnel_token_rotated` activity appears when a tunnel's Cloudflare connector secret was rotated. It always has `tunnel_id` and `tunnel_token_id`, and it may have a `reason`. The `tunnel_token_id` value names the token that the rotation issued. Rotation invalidates the previous token, yet the activity does not record that token's id. Reading `tunnel_token_id` as the retired credential is therefore a mistake.

**The shared envelope.** Both types have the common fields that also appear on activities such as `two_step_verification_method_added`, `user_consent_recorded` and `claude_user_role_updated`:

| Field | Presence |
|---|---|
| `actor` | Required; for example `APIActor`, `UserActor` or `UnauthenticatedUserActor` |
| `id` | Optional |
| `created_at` | Optional |
| `organization_id` | Optional, can be null |
| `organization_uuid` | Optional, can be null |

The `actor` is the only one of these five that a reader can count on for every such activity.

To see rotations alone, filter by type:

```
GET /v1/compliance/activities?activity_types[]=tunnel_token_rotated
```